A travel-planning startup has one agent that researches flights, compares hotels and writes itineraries. The developer is sketching custom code to pass tasks between several agents and to ask another model for a second opinion.

Claude Managed Agents covers this through an agent's `multiagent` argument in the Anthropic Terraform provider. With the `multiagent_20261001` type, an agent can hand work to subagents, start workflow runs, and consult an advisor model. The agent resource, `anthropic_beta_agent`, calls a beta API.

The argument takes an object with one key, the dated type name. The settings `subagents`, `workflows`, and `advisor` go inside that inner object:

```hcl
multiagent = {
  multiagent_20261001 = {
    subagents = { enabled = { predefined_agents = [{ self = {} }] } }
    workflows = { disabled = {} }
  }
}
```

Here the `{ self = {} }` entry lets the planner delegate to copies of itself, and workflows are off.